The product manager of a language-learning startup wants each learner to get a fixed daily allowance of dictionary lookups through the company's MCP server, whether the learner uses claude.ai or a desktop app. The server currently takes no login. Can her engineers enforce the allowance as things stand?

They cannot do it for everyone. The abuse-protection reference in the `build-mcp-app` skill, part of Anthropic's `mcp-server-dev` plugin, explains that an authless server has no token and its stateless transport gives no session ID. Claude Desktop and Claude Code users arrive from distinct IPs, but claude.ai web users all come through Anthropic's shared egress ranges, where only the aggregate pool can be limited.

The reference states the answer directly: "If true per-user limits matter, that's the trigger to add OAuth." A per-learner allowance is that kind of requirement, so the team's next step is to add OAuth to the server.